`BetaSummarizeCompaction` is an object in the Claude API's beta Messages API that compacts the whole conversation. What it returns is a signed `compaction` block, and that block comes back alone. A later request sends the block back as the first item in `messages`, where it takes the place of the messages it summarizes.